# Design note: context size for a research agent with slow tools

**Setting.** Our agent runs long sessions on the Claude Messages API. Its simulation tool uses async tools: we return a running result (a `tool_result` with `status: "running"`) immediately and a late result when output is ready, and we declare the wait tool so that Claude can pause.

**Measuring.** We use token counting, which is supported by the same rules as a Messages request. Its total covers the wait tool, the short text that the API adds to results, and any call that still reaches Claude after a compaction summary.

**Rejected: compaction on demand.** A request that sets `compaction` returns a 400 error whenever `messages` has a running result or a late result. Waiting for every simulation to end doesn't lift the restriction.

**Chosen: compaction at a token threshold.** The `compact_20260112` edit isn't the `compaction` parameter and is supported. Our pruning code normally drops the messages before a `compaction` block, with two exceptions. If an async call was still running at the block, the messages stay. If the block's `content` is `null`, no summary was generated, the API ignores the block and nothing was compacted, so the originals stay as well.

**Chosen, with tuning: context editing.** `clear_tool_uses_20250919` won't shrink simulation output, because it leaves each async call and all its results in place, including after the call has ended. That retained output can keep the prompt over the default `input_tokens` trigger. Each new ordinary result could then clear one older result and invalidate the prompt cache every time. We set `clear_at_least` to clear in larger batches.